Fatima wrote a generic Python helper that adds, edits and removes the Slack channel entries in her school network's Claude setup. She tried to reuse it one level up, for whole Slack workspaces, and found that two of the methods it depends on were missing.

In the Anthropic Python SDK, Claude Tag's beta resource `client.beta.organization.claude_tag.slack_workspaces` is narrower than `slack_channels`: no create or delete method is listed for it. It has `retrieve(id, **params)`, which sends GET /v1/organizations/claude_tag/slack_workspaces/{id}, and `update(id, **params)`, which sends POST to the same path. Both return `BetaClaudeTagSlackWorkspace`. It also has `list(**params)`, which sends GET /v1/organizations/claude_tag/slack_workspaces and returns `SyncPageCursor[BetaClaudeTagSlackWorkspace]`.

```python
def edit_workspace(client, id, **params):
    return client.beta.organization.claude_tag.slack_workspaces.update(id, **params)
```

Fatima limits the workspace version of her helper to listing, reading and updating.